A regular expression in a note-taking app's support pipeline digs the verdict out of free-form replies, and it breaks whenever the agent adds a friendly sign-off. The developer wants output that is both cheap and easy to split.

A strict template in the prompt fits. This was the cheapest final-answer instruction in Anthropic's August 2026 triage test on Claude Sonnet 5, at 13% less per run than a two-line format:

```text
4. Finish with exactly one line in this form: DECISION | LABEL | REASON where DECISION is one of: triage-now, needs-info, close-duplicate; LABEL is one of: bug-confirmed, needs-more-info, duplicate-candidate, feature-request, upstream-issue, perf, ui-polish; REASON is one clause under 15 words. Output nothing after that line.
```

It fixes the field order, lists every allowed value, limits the only free-text field and forbids trailing text. The result came from 20 issues, three runs, with prompt caching on. The developer can substitute the app's own labels.